Mei is turning an old script that fetches shipping updates into a Python MCP server. The script makes its web requests with plain blocking calls, and she wonders whether she can keep them.

The quality checklist in the mcp-builder skill's Python MCP guide, in Anthropic's anthropics/skills repository, says she cannot. All network operations must use async/await. Every async function must be properly defined with `async def`. HTTP client usage must follow async patterns with proper context managers; the guide recommends `async with` for resources that need cleanup and lists `httpx` among its key imports. A tool in the guide's style looks like this, with the network fetch awaited:

```python
@mcp.tool()
async def get_user_detailed(user_id: str) -> DetailedUser:
    '''Returns Pydantic model - automatically generates schema.'''
    user = await fetch_user(user_id)
    return DetailedUser(**user)
```